**How to set up Claude Code on an individual Pro, Max, or Ultra plan**

Claude Code is a coding tool that brings Claude models into your terminal or a supported IDE, where you can hand off complex coding tasks and still see and control what happens. One individual Pro, Max, or Ultra subscription pays for both Claude Code and the Claude web, desktop, and mobile apps. These steps are for individual subscribers; members of Team and Enterprise organizations have separate instructions.

1. Confirm that your Pro, Max, or Ultra subscription is active.
2. Install Claude Code.
3. At the login prompt during setup or first use, enter the credentials you already use for Claude. This connects the subscription to Claude Code.
4. If Claude Code is already logged in through a Claude Console pay-as-you-go (PAYG) account, run `/login` inside Claude Code to move over to your subscription plan.

**If your preferred account isn't offered as a login option**

Update Claude Code in this order:

1. Run `/logout` to end the active session completely.
2. Run `claude update`.
3. Restart the terminal completely so the change takes effect.
4. Run `claude` and pick the correct account.

**Adding your editor**

The same plan covers Claude Code in supported IDEs, including VS Code, Cursor and other VS Code forks, and JetBrains IDEs such as IntelliJ and PyCharm. Log in there with the Claude credentials you used in the terminal. Work done in the IDE counts toward the same usage limits that Claude and Claude Code share.